**Q: TypeScript has one number type and Python has two. How did the run1-toml port cope with float formatting and telling ints from floats?**

Amendment A2 to the toml 0.10.2 Translation Rulebook in anthropics/code-migration-kit-with-claude-code set three rules. Non-finite floats must format exactly as `nan`, `inf` or `-inf`, and no TODO is allowed there. Exponent-form differences, such as `1e-05` versus `0.00001`, are accepted with a marker and parity-normalized, meaning evened out when Python and TypeScript outputs are compared. Dispatch between int and float uses `Number.isInteger`, not `isSafeInteger`. Integral floats lose their ".0", which the amendment accepts and also parity-normalizes.